An IT technician at a law firm is writing a script for an office move. It must add the new conference rooms to Zoom, remove the old ones and change the app version that rooms run. She needs to know which permission her app should request.

Zoom calls these permissions OAuth scopes. The classic OAuth scopes reference in the Zoom plugin's oauth skill (`partner-built/zoom-plugin` in `anthropics/knowledge-work-plugins`) lists `room:write:admin`, described as "View and manage all users' Zoom Rooms information". Its associated APIs include Add a Zoom Room, Delete a Zoom Room and Change Zoom Rooms app version, which match her three tasks.

The same scope covers Update a Zoom Room profile, Update Zoom Room settings, Update Zoom Room account profile, Update Zoom Room account settings, Use Zoom Room controls, Config Zoom Room Controller Apps and Delete a Zoom Room user device.